The pre-sampling check in `/claude-api build-eval` decides whether production transcripts or logs can serve as eval inputs for a Claude app. It has two questions, both asked before anything is pulled: will a retention policy force deletion of the data, and does the data contain PII (personally identifiable information) that can't sit in a repo? One yes is enough to rule out copying raw data into the repo. The workflow then turns to identifier-only storage, a sample anonymized by the owner, or synthetic rewrites.